**Absolute paths and Windows backslashes in manifest matching**

Two details can stop a manifest-based plugin suggestion from matching in Claude Code. A regex anchored at the start, expecting the path to begin with `package.json`, can miss because the manifest path is usually absolute; anchoring at the end avoids that. A regex that expects only forward slashes can miss on Windows, where the path arrives with backslashes and no separator normalization is applied. Both cautions concern the `file` expression of a `manifestDeps` entry under `relevance.signals` in `marketplace.json`.